Every field is filled in, yet the final button stays gray. Samuel, who administers tools for an engineering consultancy, is trying to link Claude to Google Cloud.

In Claude Tag's **Connect a Google Cloud identity** dialog, **Connect identity** stays disabled until the admin selects **The provider's attribute condition requires the subject prefix shown above**. The attribute condition is the rule that decides which tokens the workload identity pool accepts.

Samuel should select the checkbox only if the condition really does one of these:

- pins `assertion.sub` to one or more full subjects under his **Subject prefix**
- at minimum, pins `assertion.sub` to the **Subject prefix**, or, if he mapped it, `attribute.org` to his organization ID

The prefix has the form `wimse://identity.anthropic.com/org/<your organization ID>/agent/`. He checks the provider in Google Cloud before selecting the box.